Sometimes a developer wants an agent to keep responsibility for an action, such as deleting files, while checking in beforehand. The instruction "ask for approval before deleting files" expresses that, and "never delete files" does not. The difference matters because of how Claude Fable 5.2 reads prohibitions: it treats any instruction containing "never" as absolute, which means intended exceptions have to be written out.